**We're consolidating two Anthropic organizations into one. I assumed I'd just relink our Bedrock AWS accounts to the surviving organization in the Verification Portal and the old links would get overwritten. Right?**

That won't work. The Verification Portal doesn't overwrite a link: it refuses an account or project that's already linked to another organization. You also can't unlink an account or project on your own to clear the way. Moving a link for user profiles from one Anthropic organization to another goes through your Anthropic account team, so contact them about the AWS accounts you want moved. Google Cloud projects linked for Claude Models on Google Cloud (Google managed) are moved the same way, through the account team.